A department head opens a colleague's differentiated civics plan, notices a disclaimer at the bottom, and asks why her own plans have not carried one.

The difference can come from whether the Learning Commons Knowledge Graph was connected. That connector gives Claude access to academic standards across all 50 states. For standards grounding in social studies, Anthropic's `k12-lesson-differentiation` skill follows Step 2, Ground in standards, in its SKILL.md file. If the Knowledge Graph is connected, Claude is told to use the Social Studies section of `references/learning-commons-kg.md`. If it is not connected, Claude is told to proceed from best knowledge and add the disclaimer footer to the teacher plan. Under that rule, a footer goes on plans made without the Knowledge Graph.